Ask whose name is in the token before your callback answers a self-hosted Claude Managed Agents server. If it's one user's, keep the model gateway token with the requesting session by returning `"reuse": "session"`, which is also the default. If it's your organization's and no person's, `"reuse": "deployment"` lets sessions share it, and that is the only case where sharing is appropriate. The `oauth_exchange` callback sends `reuse` next to `assertion` in a status `200` reply.